**Recovering from `EACCES` on a background session**

`EACCES` at the start of a Claude Code background session means Claude Code couldn't run its own binary to launch the background service. Wait a few seconds, then open the session or dispatch again. If the message says Claude Code is being updated, retry once the npm update finishes. An error that persists while no npm install is running means the user account can't run the installed binary: check the binary's permissions and its directory's, or reinstall Claude Code.